**Another team at my company swept effort on Claude and settled on `low`. Can I borrow their answer and delete my test set?**

No on both counts. The cost-quality curve for effort is specific to the workload and to the model, so their result describes their tasks on their model. Run your own sweep, then hold on to the sample requests and the outcome check (whatever decides pass or fail), and record where they live. You'll need them again, because three events call for a re-sweep on the Claude API: migrating to another model, making a major prompt change, and a shift in the workload itself.